On Monday morning a salon owner wants her retail shampoos sorted by what needs attention. The inventory-planner skill in Anthropic's small-business plugin gives each item a status based on days of cover, meaning how long stock on hand and on order will last, compared with the supplier's lead time and a safety buffer.

| Condition | Status | Meaning |
|---|---|---|
| cover < lead time | Too late | Ordering now shortens the stockout gap but does not close it |
| cover < lead time + buffer | Order now | This is the week |
| cover < 45 days | Order soon | Put it on the next cycle |
| cover 45–120 days | Fine | No action |
| cover > 120 days | Overstock | Not a reorder; see the slow-mover list |

With a 10-day lead time and a 7-day buffer, a shampoo with 14 days of cover is "Order now".